**I listed our marketplace under `allowedMarketplaces`, expecting it to appear for everyone in Claude Code. It didn't. Did I use the wrong key name?**

The name is valid: `allowedMarketplaces` is an alias, another way to write the managed-only key `strictKnownMarketplaces`. The mismatch is in what you expected it to do. This key is a policy gate. It controls which plugin marketplace sources users may add, but it registers nothing, so an allowed marketplace doesn't show up on machines just because it's on the list.

To restrict and pre-register marketplaces in one file, combine `strictKnownMarketplaces` with `extraKnownMarketplaces`. The first sets what's permitted, and the second handles the pre-registration.